A real estate broker subscribed to Claude Pro on her iPhone, paying through the Apple App Store. She now wants her agents on the Claude Team plan and hopes that her current account can simply become the team's account.

How she paid changes the path. Apple doesn't allow third-party cancellation of App Store subscriptions, so in-place upgrades, which convert the existing organization into the Team organization, work differently for Pro or Max subscribers who signed up there. By default, she will upgrade to a new, separate Team organization.

An in-place upgrade is still possible with two steps beforehand. She first cancels her iOS subscription, and then she waits for the billing period to end. Cancelling alone isn't enough; the period has to run out. Her choice is between accepting a separate Team organization now and upgrading in place after the current billing period finishes.